**I've written technical docs for years, so I assumed the body of a SKILL.md is basically a user manual for whoever installs the plugin. Correct?**

That is mistaken. According to the create-cowork-plugin skill in Anthropic's knowledge-work-plugins repository, which guides people through building a new plugin for Claude Cowork, "Skills are for Claude". The body of a skill should be written as instructions for Claude to follow, not as documentation for the user to read. Its implementation guidelines say the same thing: skill bodies are directives about what to do, not messages to the user. Documenting the plugin is the job of a separate file, the `README.md` at the plugin root.